# Worked example: a database MCP server that won't connect

A developer uses the TypeScript Claude Agent SDK with DBHub, an MCP (Model Context Protocol) server that queries Postgres. It runs as a local stdio process started by `npx`:

```typescript
mcpServers: {
  postgres: {
    command: "npx",
    args: ["-y", "@bytebase/dbhub", "--config", "dbhub.toml"]
  }
}
```

The server's status comes back as `"failed"`, so she works through the common causes.

1. **Installation.** For an `npx` command, the package has to exist and Node.js has to be in the PATH. She verifies both.
2. **Environment.** Required tokens and credentials must be set, and a stdio server's `env` field, where one is used, must match what the server expects. Her `dbhub.toml` refers to `${DATABASE_URL}`, so she confirms that the variable is set.
3. **Connection string.** A database server can fail on an invalid connection string, so she checks the format and confirms that the database is accessible.
4. **Network.** An unreachable URL or a blocking firewall is the check for remote HTTP/SSE servers, so it would apply if she connected to a remote server.

With those cleared, she suspects slow startup. Connections to stdio, HTTP, and SSE servers in `options.mcpServers` time out after 30 seconds by default. The `MCP_TIMEOUT` environment variable raises that limit and takes milliseconds, so 60 seconds is written like this:

```bash
export MCP_TIMEOUT=60000
```

A longer wait is only one remedy. She can also read the server logs for causes of slow initialization, pre-warm the server before starting the agent, or switch to a lighter-weight server if one is available.